A technology lead at a wealth firm is cataloguing what her advisors could install for Claude. She knows about Anthropic's own package for advisors and wonders whether the data and investment companies her firm works with have built packages of their own.

Some have. Anthropic's Claude for Financial Advisors plugin bundles advisor skills and connectors into a single install, and certain partners offer separate plugins alongside it. At the time of Anthropic's announcement, BlackRock was launching one for Advisor Center, the channel through which BlackRock's connector brings its portfolio construction expertise, model portfolios and institutional analytics into Claude. That BlackRock plugin was joining plugins that already existed from S&P Global and LSEG.

Her catalogue would list S&P Global and LSEG as existing partner plugins and BlackRock's Advisor Center plugin as launching when Claude for Financial Advisors was announced.